Full rights over the AWS KMS key seemed like plenty to the developer of a campsite-booking assistant, who created the key himself. Now he wants to connect it to a workspace, and he notices that his IAM role says nothing about workspaces.

Attaching a customer-managed encryption key (CMEK) on Claude Platform on AWS takes permissions on both ends. The IAM principal he signs in with needs a workspace action and three key actions.

For the workspace, either one of these:

- `aws-external-anthropic:UpdateWorkspace`
- `aws-external-anthropic:CreateWorkspace`

On the key, all three of these:

- `kms:DescribeKey`
- `kms:Encrypt`
- `kms:Decrypt`

His role covers the second list, so one action from the first list has to be added. The target workspace must have no key attached and can't be the Default Workspace.